Omar's contracts are scattered. Signed PDFs sit in his downloads, the intake spreadsheet is on a shared drive, and the policy memo is buried in an email. He wants Claude to fill in the spreadsheet and is unsure what to hand over or where the results will land.

Contract to ledger extraction in Claude Cowork runs from a single working folder. Omar drags three kinds of files into it: the executed contract PDFs, the revenue recognition (rev-rec) intake template and the accounting policy memo. A folder could look like this:

```
Revenue / Intake / 2026-W17
  Northwind-MSA-executed.pdf
  Helio-order-form-3.pdf
  revrec-intake-template.xlsx
  asc606-policy.md
```

He then points Claude at the folder, whose name shows in Cowork's chat bar. Claude reads each contract and writes two things back to that same folder: the populated intake sheet and the exception list.